The keep-alive schedule in Anthropic's prompt caching tests on the Claude API was one request every 4 minutes, with the interval counted from the moment the previous request started. Each request repeated the unchanged prefix and set `max_tokens: 0`, so that the 5-minute cache outlasted the pause. A missing request can break the chain. In the Claude Fable 5.2 test, whenever the client gave up waiting for a keep-alive request, the cache expired, and the following keep-alive request had to write the prefix a second time.